JSON data comes in two container forms, keyed objects and lists, and the Model Context Protocol (MCP) 2026-07-28 schema types the contents of both as `JSONValue`. A structure written `{ [key: string]: JSONValue }`, pairing string keys with JSON values, is named `JSONObject`. A list written `JSONValue[]` is named `JSONArray`.

```typescript
type JSONObject = { [key: string]: JSONValue };  // string keys to values
type JSONArray = JSONValue[];                    // list of values
```